**The Agent tool and indirect prompt injection in Claude Code**

The Agent tool in Claude Code was hardened in version 2.1.210, released July 14, 2026. The threat it was hardened against was indirect prompt injection, in which instructions arrive inside material that a model reads and do not come from the user. The specific route covered by the change was content that a subagent, an agent handling delegated work, had read.